For details on architecture, telemetry, and controls when Claude Desktop runs against your own inference provider, the mode known as Claude Desktop on third-party (3P), read the Claude Desktop Security Overview (Third-party platforms). Questions about the threat model, sandbox boundaries, and data flows are treated in depth in the Claude Cowork Desktop Security Architecture Overview, which is available by requesting access. Both documents are on Anthropic's Trust Center at trust.anthropic.com.